**Checking that a failure branch actually runs**

A code path for mismatched structured output seldom executes in normal Claude API traffic, so a developer may want to force it. Three things are needed: a brief prompt, a token allowance of at least 1,024 in `max_tokens` (with less, the request can stop at that limit), and this raw JSON schema, in which each object demands a `next` that refers to the root:

```json
{
  "type": "object",
  "properties": {
    "next": { "$ref": "#" }
  },
  "required": ["next"],
  "additionalProperties": false
}
```

Keep it out of other requests, since recursion in schemas is unsupported despite this one being accepted. Sent to a model that returns the value, among those later than Claude 5.5, it produces `schema_enforcement_failed`.